**A teammate says `"limited"` networking in a Claude Managed Agents environment is all or nothing, with no way to name the hostnames we care about. True?**

That's mistaken. In a Managed Agents cloud environment (beta `managed-agents-2026-04-01`), the `networking` object can keep `"type": "limited"` and also list the hosts that the environment may reach. The list is an array called `allowed_hosts`, and it sits next to `allow_package_managers` and `allow_mcp_servers`. Here is a body for `POST /v1/environments` that allows one host:

```json
{
  "name": "restricted-env",
  "config": {
    "type": "cloud",
    "networking": {
      "type": "limited",
      "allow_package_managers": true,
      "allow_mcp_servers": true,
      "allowed_hosts": ["api.example.com"]
    }
  }
}
```

Replace `api.example.com` with your own host, and add further entries to the array for each additional one.